Keiko manages the lists of prospects that a telecom reseller's sales team works from. Checking and filling in those records is expensive, and too many still turn out wrong. She wants a published result from another company before asking her CFO to fund AI for the task.

Anthropic's September 15, 2026 article "Building an AI-native revenue organization," about rolling out Claude across sales, gives one from Cox Communications. According to the article, Cox Communications reported a 7x return in its first year of AI investment. It also cut the cost of validating and enriching sales leads by 86%, and it brought accuracy up from 18% to 97%. Keiko can cite all three figures in her request, noting that they describe Cox Communications' results as presented in Anthropic's article.